A retired schoolteacher has a notebook full of names, birth years and death years copied from relatives, and she wants to know who those people actually were: where they lived, what happened to them, and whether any documents about them survive. AncestralFire, a plugin listed in the Claude marketplace, is built for this kind of interest. It is described as a way to do genealogy and family history with Claude, and its listing opens with the line "There's more to your family tree than names and dates." The listing says users can get to know their ancestors through their lives, places, stories and primary historical records. To begin, she adds the plugin from its marketplace page with the "Add to Claude" button.